**How do I give Claude tools from our database through a Claude Code plugin, and what will it be called once it loads?**

Add an MCP server, the plugin component that gives Claude tools from an external system. Declare it in a file named `.mcp.json` at the plugin root. This declaration starts a local server called `db` from a script that ships inside the plugin:

```json
{
  "mcpServers": {
    "db": {
      "command": "node",
      "args": ["${CLAUDE_PLUGIN_ROOT}/server.js"]
    }
  }
}
```

In Claude Code's `/mcp` list, the displayed name combines the word `plugin`, the plugin's name and the server's name. For a plugin called `my-plugin`, the `db` server appears as `plugin:my-plugin:db`.